**Q: I closed Claude Code while it had scheduled tasks, a background shell command and a subagent going. Will all of that start up again when I resume?**

Only some of it. When Claude Code resumes a session from its transcript, session-scoped scheduled tasks are restored, with some exceptions. Background Bash tasks and monitor tasks aren't restored.

Interrupted work still leaves a trace. A background subagent, background Bash command, or workflow that ended with the previous process shows up in the resumed transcript as a note that it didn't finish. In your case, expect the scheduled tasks back unless an exception applies, and expect notes for the shell command and the subagent if both ended when you closed Claude Code.